**Q: To skip building auth for my MCP server, I thought I'd combine two checks: source IP in Anthropic's outbound ranges, plus a JA4 match. Good enough?**

No, and each check has its own problem.

Anthropic's outbound addresses (`160.79.104.0/21` and `153.61.208.0/20`) are shared by all Anthropic customers. A request from them shows that it passed through Anthropic, but it doesn't show which customer sent it. An IP allowlist can be one layer, but it shouldn't be your only access control.

JA4, like JA3, is a TLS fingerprint. Don't use either one to identify requests from Anthropic, because a software update on Anthropic's side can change the fingerprint at any time. A rule that matches today's value could then reject legitimate tool calls.